**Q: My site sends Content Security Policy headers. What do I need to allow so the Zoom Meeting SDK for Web can run?**

If you use Content Security Policy (CSP) headers, they have to be configured to allow the SDK. The browser support reference in the Zoom plugin for Claude (anthropics/knowledge-work-plugins) gives this policy:

```
Content-Security-Policy: 
  default-src 'self';
  base-uri 'self';
  worker-src blob:;
  style-src 'self' 'unsafe-inline';
  script-src 'self' 'unsafe-inline' 'unsafe-eval' https://zoom.us *.zoom.us dmogdx0jrul3u.cloudfront.net blob:;
  connect-src 'self' https://zoom.us https://*.zoom.us wss://*.zoom.us;
  img-src 'self' https:;
  media-src 'self' https:;
  font-src 'self' https:;
```

Workers may load from `blob:`, and scripts from your origin, Zoom's domains, `dmogdx0jrul3u.cloudfront.net` and `blob:`. Connections cover your origin, `https://zoom.us`, `https://*.zoom.us` and `wss://*.zoom.us`. Images, media and fonts are each allowed from `'self'` and `https:`.